A deploy failure that a person spotted and no alert reported is the scenario of one fictional test fixture in On-Call Kit (anthropics/oncall-kit on GitHub). The invented team had no alert on staging deploy lag, meaning how far staging trails the main branch. The stalled staging pipeline therefore went unflagged until a team member noticed that a change from that morning wasn't deployed. The responder sums it up as "humans were the alarm today." This thread is INC-2029, stored at `test-fixtures/corpus/threads/INC-2029.md` and explicitly labeled "FICTIONAL — test fixture"; it does not record a real incident.